# Design Note: What Stays in an MCP Chat Client's History

The TypeScript client in the Model Context Protocol (MCP) tutorial "Build an MCP client" (2026-07-28) keeps its conversation in the array `this.messages` and sends that array to Claude through the Messages API on every request. Whatever remains in it is therefore sent again. Four situations remove content or keep it out.

**Refused queries.** A `stop_reason` (the response field explaining why Claude stopped) of `refusal` means that Claude declined. The client tells the user and takes the query out of the conversation, so a follow-up doesn't repeat it.

**Truncated replies.** With `max_tokens`, the reply ended early. The user sees the partial text and a notice that it is incomplete, but the fragment is not added to the history.

**Failed queries.** During a tool call, only a `ProtocolError`, thrown for a rejected call or a schema mismatch, is caught and reported to Claude. Any other error, a timeout or a closed connection for example, ends the query and is displayed to the user. The chat loop catches the exception from `processQuery` and truncates the array to the length it saved beforehand:

```typescript
const historyLength = this.messages.length;
try {
  const response = await this.processQuery(message);
  console.log("\n" + response);
} catch (e) {
  this.messages.length = historyLength;
  console.log(`\nError: ${e instanceof Error ? e.message : String(e)}`);
}
```

The failed query is gone before the next one is typed.

**Deliberate resets.** The `chatLoop` method, which reads input through `readline`, treats `clear` as a request to forget everything and sets `this.messages = []`. Its other special inputs never enter the history either: `quit` leaves the loop, and empty lines are ignored.